Consider a prompt called `code_review` whose `language` argument has been resolved to `python`, while its `framework` argument stands at `fla`. A Model Context Protocol (MCP) client on version 2026-07-28 sends the argument being completed under `argument` and the settled one under `context.arguments`, so the server receives both. The three properties below, together with the mandatory `_meta` object that is not shown here, make up the params of a `completion/complete` request.

```json
"ref": {"type": "ref/prompt", "name": "code_review"},
"argument": {"name": "framework", "value": "fla"},
"context": {"arguments": {"language": "python"}}
```